Why would a cloud run of a Cowork scheduled task appear in Compliance API results while a Claude Code cloud scheduled task does not? Claude Code cloud sessions, scheduled or otherwise, are left out by the session endpoints, with one exception: those belonging to a project in the new projects experience (beta coverage) count as remote. Cowork, by contrast, is on the short list, with Claude Tag, Claude Duet and the new projects experience, that Claude Enterprise organizations get from the remote session endpoints.